`tools` is a read-only Attributes List in the `anthropic_beta_agent` data source, which the Anthropic Terraform provider uses to retrieve a Managed Agents agent. Its nested schema offers three variants: `agent_toolset_20260401`, `custom` and `mcp_toolset`. Each of the three is typed as Attributes, is read-only, and has a nested schema of its own.